Some 300 of the auction lots that an antiques marketplace sent to Claude for condition summaries came back with no summary. The developer has two questions from the finance lead: what went wrong, and did the company pay for those failures?

The Message Batches API marks such requests with the result type `errored`. It means that the request ran into an error and no message was created. Causes include an invalid request and an internal server error. The details are in the entry's `result.error`, which follows the standard error shape. `errored` requests aren't billed, so the 300 failures cost nothing.

This Python SDK loop prints each failed lot with its error type:

```python
import anthropic

client = anthropic.Anthropic()
for result in client.messages.batches.results("msgbatch_01HkcTjaV5uDC8jWR4ZsDV8d"):
    if result.result.type == "errored":
        print(result.custom_id, result.result.error.error.type)
```